Scores for a meeting-notes summarizer move by about two points between identical eval runs. Its developer proposes ending the tuning once a round gains less than 0.2 points, thinking that a tight threshold is the rigorous choice.

In `/claude-api hillclimb`, the "until plateau" rule stops the loop when the target improves by less than delta for K consecutive rounds, with K at least 3. Delta has to sit above the eval's noise floor, the variation measured before the loop starts with nothing changed. A stopping threshold finer than the eval can resolve never fires honestly: with two points of noise, random swings decide whether a round clears 0.2.

The developer therefore sets delta above the measured two points. Where baseline scores swing too widely across repetitions, the workflow's advice is to raise the number of reps or pick a calmer slice of the eval.